Rosa runs IT for a small architecture firm and is about to write instructions telling staff how to let Claude work on the web pages they already have open in Chrome. Before she does, she wants to know whether she has to switch anything on first.

The feature she needs is Claude in Chrome, a browser extension that lets Claude work in a user's open Chrome page. Its starting state depends on the plan. Team plans have it on by default, so if Rosa's firm is on Team, the organization setting is already on. Enterprise plans also get it on by default, unless the organization has already disabled it. One exception applies: where an organization has enabled HIPAA, the extension remains off until an Owner or Primary Owner enables it in **Organization settings**. In every case, the extension still has to be deployed or installed.